**Q: I'm planning a React Native app that talks to Claude on Vertex AI, and my Jest tests run under jsdom. It's all JavaScript, so Anthropic's Vertex SDK should be fine in both, right?**

Neither one is supported at this time. `@anthropic-ai/vertex-sdk`, the TypeScript/JavaScript library for accessing Claude via Google Vertex AI, does not support React Native, and it does not support Jest's `"jsdom"` environment. Jest itself is supported from version 28 onward, provided the tests use the `"node"` environment, so run the tests that touch this library there.

If you would like the library to work in another runtime environment, register your interest on GitHub by opening an issue or upvoting an existing one.